Either an allow rule or a pass from the safety review is needed before a Bash command from Claude will execute on a GitHub run. A command that no allow rule covers and that the safety review does not pass will not run. This check on shell commands is a documented limitation of Claude Code Action, the action that brings Claude Code to GitHub PRs and issues.